**Q: Does the claude-code-playground CLA cover later work too, and does Anthropic promise anything back?**

Yes to both. Under version 2.2 of the Individual Contributor License Agreement for claude-code-playground, the contributor accepts its terms for contributions "present and future" that they submit to Anthropic, PBC, so later submissions fall under the same terms. In return, Anthropic, PBC agrees not to use those contributions in a way that is contrary to the public benefit, or inconsistent with its bylaws. The bylaws that count are the ones in effect at the time of the contribution.